**Cluster, host, Owner account or session: suspected intruders**

A cluster or host that runs an MCP tunnel stack becomes a compromise trigger in Claude Enterprise as soon as an intruder is suspected in it. The response is then carried out for each tunnel that has an install in that cluster or host, which may be more than one tunnel. An Owner's account or session is a trigger as well: suspecting an intruder there also starts the compromise response.